**Caller and audience in an AKS Entra token request**

A token request from an Azure Kubernetes Service (AKS) pod to Microsoft Entra, made to obtain Claude API access, says both who is asking and whom the token is for. Each answer is a client ID, and they must not be swapped. The one asking is the managed identity, whose client ID arrives in the pod through the webhook-injected variable `AZURE_CLIENT_ID`. The recipient is the app registration created as the Claude API audience; its client ID is written `<APP_ID>` and appears in the scope `api://<APP_ID>/.default`.